**Second AWS account can't reach Claude Platform on AWS**

*Claude Platform on AWS works fine from our staging account. In the production account, the same code fails on all requests with "Outbound web identity federation is disabled for your account". I remember running some enable command a while back. Wasn't that enough?*

The command has to be run once for each AWS account, so running it for staging doesn't cover production. When every request to Claude Platform on AWS comes back with that message, run this for the account that is failing:

```bash
aws iam enable-outbound-web-identity-federation
```

One run is enough for that account. If you add more AWS accounts later and see the same message on every request from them, run the command once for each of those too.